Anthropic's `bar-prep-questions` skill, in the Law Student plugin of the claude-for-legal repository, teaches students which body of law to apply by default. On the MBE and MEE portions, the default answer is the Uniform Bar Exam (UBE) or majority rule, unless the question says to apply state law. On a state-specific essay day, such as California's essay subjects, the NY Law Exam or the Florida state essay, the default is the jurisdiction's own rule. The skill's advice is: "Check the call of the question."